**Q: I work with our sales team and want my workshop agent to help them prepare for customer conversations. Which pieces of the agent-sdk-workshop library would I turn on?**

That matches one of the suggested ideas for the Freeform breakout in Anthropic's agent-sdk-workshop: a sales ops agent. It uses two tool categories, `knowledge` and `support`, to provide customer research and CRM context. Freeform is the build-your-own exercise where nothing is pre-selected, so you enable those tools yourself in `config.py` and write the system prompt from scratch. Following the suggested approach, uncomment one of the two categories first, run `./workshop breakout freeform` from the repo root, and add the second afterward. You also need mock data, copied from another breakout or written by you.